**`TypeError` from a Python Models call after upgrading to API version 2026-10-21**

A `TypeError`, or a type checker complaint, on a Models call in the Claude Python SDK for API version `2026-10-21` can come from a leftover `betas` argument. Neither `client.models.retrieve()` nor `client.models.list()` accepts it anymore, and `anthropic.types.ModelListParams` lacks the matching key. To keep sending beta headers, route the request through the beta namespace, `client.beta.models`:

```python
page = client.beta.models.list(betas=[beta])
```